Whether a failed OpenTelemetry span delivery from the Claude API gets another attempt later depends on how it failed. An endpoint that answers `408`, `429` or a `5xx` status is tried again, and so is one that timed out, had an invalid address, or hit a connection, TLS or DNS failure. The number of attempts is limited. A failure outside that list, such as a `401` or `404` response, falls outside the API's retry rule for telemetry destinations.